**Managing service credentials and allowed or blocked domains from code**

A team that controls what Claude can reach from Slack may need to update service credentials, or to change which domains are allowed or blocked. Both can be done programmatically on a Claude Tag Bundle, the named set of tool access attached to a channel or workspace. For domains, the Claude Tag API (beta, Claude Enterprise only) offers domain endpoints, which come with match fields and limits. For credentials it offers credential endpoints, which come with credential types and limits of their own.